Losing the reader of its stdout doesn't stop a runner in a Claude Code self-hosted environment (public beta for Team and Enterprise plans). It continues to run but never writes to stdout again during that run. Check stderr instead: while that stream remains open, it receives the runner's subsequent status output, including any `[runner:fatal]` lines, along with the line that announces the change, `Nobody can read this process's stdout anymore`.